An obligations matrix, in Anthropic's guide "The AI investment firm", is where Claude puts the terms it extracts from side letters and limited partnership agreements (LPAs). The team then uses the matrix for three purposes: most-favored-nation elections, fee checks, and investor reporting. The guide presents this as the way Claude helps track investor obligations.